Losing contact with a trial participant does not remove that person from the intent-to-treat (ITT) analysis. Whatever was collected up to the last contact still counts, and the statistical analysis plan governs how the gaps are treated. The loss is also reported: the sponsor is told, and the IRB (institutional review board) is informed as its own requirements dictate. Anthropic's clinical-trial-protocol skill, in the anthropics/healthcare GitHub repository, sets out these rules for lost-to-follow-up participants.